An agent that acts both as coordinator and as its own subagent has two scopes worth writing down: the full job, and the narrower piece that one copy takes on. In Claude Managed Agents (beta), where the roster entry `{"type": "self"}` allows such copies, both scopes fit in one short text, such as "Researches a question end to end. A copy can be spawned to own one well-scoped sub-question." The place for that text is the agent's `description` field.